Braintrust is an AI-powered recruiting platform, listed in Anthropic's customer case study as a small company in the recruiting industry located in North America. It uses Claude through the Claude Platform. The company puts Claude to work for two groups: its clients, whose hiring process it aims to speed up, and job seekers, whom it helps to advance their careers.